**Q: I'm running Claude Code in auto mode, so I figured every edit would go through. One keeps failing with `This edit changes the frontmatter of a protected file`. How do I get past it?**

Auto mode doesn't guarantee that every edit succeeds. This message appears in auto mode when the edit would change the frontmatter, the metadata block at the top of the file, of a file that Claude Code treats as protected. If the edit keeps failing, stop having Claude repeat it and make the change by hand: open the protected file in your editor and edit its frontmatter yourself. Then let Claude continue with the rest of the task.